**Where's the switch for the feedback buttons in our Claude organization?**

Look for the Rate chats setting under Organization settings > Data and privacy. On Claude Team and Enterprise plans, an Owner uses it to turn user feedback on or off for the organization. Anthropic's guidance for nonprofits doesn't favor either value: check how yours is currently set, pick one, and record the choice in your AI use policy, in the part that describes how Claude handles your data. If you leave feedback on, the suggested policy wording also tells staff not to submit feedback on conversations that contain client or donor details.